Streaming from Bedrock changes in one respect between 0.x and 1.x of the `anthropic` Python SDK: an event whose type the SDK does not recognize is now skipped and never yielded to the calling code. The rule is written for unknown event types in general, and just one such event is known in practice. That event is the invocation metrics frame, named `amazon-bedrock-invocationMetrics`.